**`message_stop` on a cut-off Agent SDK stream**

`message_stop` is the raw Claude API event that closes a streamed message in the Claude Agent SDK when partial message streaming is on (`include_partial_messages=True` in Python, `includePartialMessages: true` in TypeScript). From Claude Code v2.1.290, it is delivered before the turn ends even when the stream is cut off partway through a message. The events that normally precede it are less dependable on such a message: `content_block_stop` and `message_delta` can both be missing before that `message_stop`.